`"display": "summarized"` is the opt-in that makes a Claude API stream include a thinking summary. It goes inside the `thinking` parameter next to `"type": "adaptive"`. On Fable 5/5.1/5.2, Mythos 5/5.1/5.2, Opus 4.7+ and Sonnet 5+, `display` defaults to omitted, which leaves the thinking text empty. A Python SDK request that opts in looks like this:

```python
with client.messages.stream(
    model="claude-opus-5-6",
    max_tokens=64000,
    thinking={"type": "adaptive", "display": "summarized"},
    messages=[{"role": "user", "content": "Analyze this problem"}]
) as stream:
    for event in stream:
        if event.type == "content_block_delta" and event.delta.type == "thinking_delta":
            print(event.delta.thinking, end="", flush=True)
```